Application code that reads Claude's sandbox output by block type has to be reviewed once its requests leave the legacy code execution tool. The legacy version, `code_execution_20250522`, ran Python only and reported outcomes as `code_execution_result`. From `code_execution_20250825` onward, the Claude API drops those Python execution blocks and reports two kinds of work separately. File operations come back under types matching `text_editor_code_execution_*_result`, and Bash commands come back as `bash_code_execution_result`.